**If a user cancels, or my server shuts down mid-job, will the Claude API complain about an async tool call that never finished?**

It won't, because the API never requires an async tool call to end. The trouble shows up later. Suppose the user returns and you send the same conversation again. The call's latest `tool_result` still has the status `running`, so Claude might wait for a result that will never come.

Whenever your application stops work on a conversation, ask whether you can still send the call's real outcome. If you can, you don't have to end the call early. If you can't, end it by writing a result with the status `failed` into `messages`, so that Claude knows the call is over.